A release engineer at a mobile app company wants a quick terminal command to give the deployment pipeline its own identity before scripting anything. The Claude API reference example for the beta Create Service Account endpoint does that:

```bash
curl https://api.anthropic.com/v1/organizations/service_accounts \
    -H 'Content-Type: application/json' \
    -H 'anthropic-version: 2026-10-21' \
    -H "Authorization: Bearer $ANTHROPIC_API_KEY" \
    -d '{
          "name": "ci-deploy-bot"
        }'
```

The variable name can mislead him. Although it is called `ANTHROPIC_API_KEY`, the bearer value must be an OAuth access token with the `org:admin` scope, from `ant auth login --scope org:admin` or a workload identity federation rule. Admin API keys are not accepted. Since the body sets only `name`, the new service account `ci-deploy-bot` gets the default `organization_role` of `developer`.